A bookkeeper at a furniture importer spends Monday mornings on three chores: turning a customer's purchase order into a bill, adding new suppliers whose invoices arrived over the weekend, and finding out how much money the firm holds in each currency. He would like to ask for these things in ordinary sentences instead of clicking through screens.

The Airwallex plugin in the Claude marketplace addresses this kind of work. According to its listing, users can "Orchestrate actions across your account in plain language," and it names three examples: setting up invoices from a PO (purchase order), onboarding suppliers from invoices, and checking current cash position across currencies. The listing adds "and more" after those examples. All three of the bookkeeper's chores appear among the uses Airwallex describes for the plugin.